A crossword-setting tool exists in two forms: an agent built on Managed Agents and a small script that calls the Messages API. Given a link to an article on lighthouses, the agent reads it for clue ideas. The script sends the same link and no page is retrieved.

The difference lies in how each product offers the web fetch tool, which retrieves webpages and PDFs for Claude. Managed Agents have it on by default in the agent toolset. A Messages API request has it only when `tools` contains a `web_fetch` tool, as in this Python SDK call:

```python
response = client.messages.create(
    model="claude-opus-5-6",
    max_tokens=4096,
    messages=[{"role": "user", "content": "Suggest clues from https://example.com/lighthouses"}],
    tools=[{"type": "web_fetch_20260318", "name": "web_fetch"}],
)
```

The default comes with fewer settings. Web fetch in Managed Agents has no `max_uses`, `citations` or `cache_control`, so settings that use them belong in the Messages API script.